**Q: Our reviewer rejects any Claude tool class in Java that is nested without `static`. Is that a style preference, or does something actually break?**

Something does break. When Claude asks for a tool call, the Anthropic Java SDK turns the tool's JSON input into an instance of your tool class. It does that deserialization with Jackson Databind (`com.fasterxml.jackson.databind`), and Jackson Databind can't instantiate a non-static inner class. Two kinds of declaration work: a top-level class, or a nested class marked `static`.

```java
public class BillingService {

    static class FindInvoice {   // OK: static nested class
        public String invoiceNumber;
    }

    class CancelInvoice {        // Not OK: non-static inner class
        public String invoiceNumber;
    }
}
```

To fix `CancelInvoice`, add `static` or move it out to the top level.